A finance analyst named Tomás is asked, "Which of our designers ran up the Claude bill in the #brand channel?" He opens claude.ai expecting a list of names with amounts beside them and finds only channels.

That is how Claude Tag reports spend in claude.ai: per channel, not per user. Work that Claude does in a Slack channel is charged to the organization's usage balance and never to any user's seat. Tomás can see what #brand cost on the usage page at `claude.ai/admin-settings/usage/claude-tag`, which breaks spend down by channel. If his organization is on a Claude Enterprise plan, he has one more route: the Analytics API returns channel spend per Slack user.